**What permission policies can show up for web_fetch when I read a Bedrock agent in Terraform?**

Three. In the Anthropic Terraform provider, the `anthropic_beta_bedrock_agent` data source reads a Managed Agents agent on Amazon Bedrock. Its block `tools.agent_toolset_20260401.configs.web_fetch.permission_policy` is documented as the permission policy for tool execution, and it contains the nested attributes `always_allow`, `always_ask` and `auto`. None of these three has any documented fields of its own, so the schema lists nothing further beneath them. The block is read-only, which means that the data source reports the policy and you don't set it there.